**Which credential creates a Workspace through `claude.googleapis.com`**

A developer used to calling the Claude API with `$ANTHROPIC_API_KEY` switches credentials when creating a Workspace on Google Cloud (Anthropic managed). The request to `claude.googleapis.com` authenticates with an access token from Google Cloud, which this command prints:

```bash
gcloud auth application-default print-access-token
```

Command substitution inserts the output into the header of the Create Workspace request (`POST /v1/organizations/workspaces`), giving `Authorization: Bearer $(gcloud auth application-default print-access-token)`. The bearer scheme matches the direct Claude API call, and only the credential differs.